**We've got a skill set up through the Claude API and the team wants to push a new revision of it, then see every revision we've made so far. Where do those calls go?**

Revisions are called skill versions in the Claude API's beta Skills API, and they are nested under the skill they belong to. The path is `/v1/skills/{skill_id}/versions`, with `{skill_id}` set to your skill's identifier. To add the new revision, send a POST to that path, which is the Create Skill Version endpoint. To see the skill's versions, send a GET to the same path, which is List Skill Versions.

```
POST  /v1/skills/{skill_id}/versions   Create Skill Version
GET   /v1/skills/{skill_id}/versions   List Skill Versions
```